**Q: Can gateway sign-in in Claude Desktop on 3P satisfy Conditional Access policies? We run Windows, macOS and a few Linux machines.**

Set `inferenceGatewayOidcAuthFlow` to `broker`. It uses Web Account Manager on Windows or Company Portal on macOS and can satisfy Conditional Access device and token-protection policies. It does not work on Linux.

The broker needs Microsoft Entra ID. In `inferenceGatewayOidc`, the key that describes the gateway's external identity provider, set `issuer` to:

```
https://login.microsoftonline.com/{tenant-id}/v2.0
```

Add the redirect URIs for the Entra ID application registration as well. `inferenceGatewayOidcAuthFlow` is deprecated in favor of `inferenceIdpAuthFlow` with `inferenceIdpOidc` once every desktop's release reads them, but it keeps working with no end date set.